Claude has put a question to you in a Cowork task, you haven't replied, and the time you asked to be prompted arrives. In Claude Desktop deployed with an organization's own model provider, nothing new appears in that conversation until you answer Claude there, though the app shows a notification when the request came from you. Don't archive the task or thread in the meantime if you still want the prompt, because Claude Desktop then switches it off. What is being held back is your reminder.